**Proposal response: one tuned prompt per model in a routed Claude conversation**

*Proposal.* Our coding assistant moves a conversation between Claude Fable 5.1 and an older fallback model on the Claude API. The author wants a separate `system` prompt and tool set for each model, both stored as constants, plus a one-line notice in the prompt after any fallback.

*Decision.* Declined in this form.

*Reasoning.* Preserved thinking validates a replayed `thinking` block with a prefix check, which requires the conversation before the block to be unchanged. Changing `model` is not an edit, but changing what accompanies it can be.

1. Constant prompts do not help. When one model prefix-checks blocks produced by another, a fixed prompt or tool set per model breaks preserved thinking, even though neither constant is ever modified.
2. The fallback notice is a re-rendered prompt that outlives the switch, as is any prompt keyed to whichever model answered last. Breaks triggered by a switch appear as `system_rerendered`, `tool_set_changed`, `tool_schema_changed` or `predecessor_missing`.
3. The author's test ended on the downgraded turn and saw nothing wrong. That proves little, because on a downgrade the edit is reported only on the next Claude Fable 5.1 turn.
4. The author also compared request bodies offline. With per-model prompts, such a diff errs in both directions: it can flag a pair that the API accepts and pass a pair that the API rejects. The result has to be confirmed against the API.

*Requested changes.* Send identical `system` and `tools` wherever one model checks the other's blocks, delete the notice, and remove the filter on `type == "thinking"` that runs at the switch. Extend the test through the return to Claude Fable 5.1.